A student who transferred to a law school in another state is about to sign her first letter to a clinic client and wonders whether the signature block in the template is good enough. The `client-letter` skill, part of the legal-clinic plugin in Anthropic's anthropics/claude-for-legal repository, says to check the jurisdiction's student practice rule for required disclosure language in letters signed by a law student. According to the skill, some jurisdictions require specific forms, and most require that the student identify themselves as a law student or certified legal intern and identify the supervising attorney. The skill's templates for routine letters use a generic form of sign-off. She therefore needs to look up her new jurisdiction's rule and conform the sign-off to it before sending.